**Annotated listing: reading a task-budget request line by line (Claude API, Python SDK)**

The request below gives `claude-opus-5-6` a task budget. A task budget is an advisory token allowance for an entire agentic loop, meaning all the work Claude does in response to one user message that carries no tool results. The feature is in beta.

```python
client = anthropic.Anthropic()

with client.beta.messages.stream(
    model="claude-opus-5-6",
    max_tokens=128000,
    output_config={
        "effort": "high",
        "task_budget": {"type": "tokens", "total": 64000},
    },
    messages=[
        {"role": "user", "content": "Review the codebase and propose a refactor plan."}
    ],
    betas=["task-budgets-2026-03-13"],
) as stream:
    response = stream.get_final_message()

print(response.usage)
```

**`max_tokens=128000`** stands at the top level of the call, apart from the budget.

**`output_config`** holds two complementary settings. `effort` governs how thoroughly the model reasons about each individual step. `task_budget` caps the total work across the whole loop.

**`"type": "tokens"`** never varies, because `"tokens"` is the only value for this field.

**`"total": 64000`** is the number of tokens that the model can spend. Four kinds of content draw on it: thinking, tool calls, tool results and output.

**`betas=[...]`** supplies the beta header `task-budgets-2026-03-13`, which a request with a task budget must include.

**`stream.get_final_message()`** is called inside the `with` block and returns the completed message.

**`print(response.usage)`** shows token usage but nothing about the budget. The server injects a countdown marker throughout the conversation, and the marker updates as `claude-opus-5-6` thinks, calls tools, writes output and processes tool results. That countdown reaches the model alone. The response has no remaining-budget field, `usage` carries no `task_budget` information, and the SDK offers no accessor for it.